An auction house's lot-description tool shows an error banner only when a job fails. One request has shown neither a result nor a banner since lunch, and the developer wonders when it will time out.

In a self-hosted environment of Claude Managed Agents (beta), a session that no worker claims does not fail: it stays queued and waits. The work queue stats show what is happening. `workers_polling` counts workers that polled in the last 30 seconds, and `depth` counts items waiting to be claimed. With the Python SDK, run from operations tooling outside the worker host with the organization API key:

```python
import os

import anthropic

client = anthropic.Anthropic()

stats = client.beta.environments.work.stats(os.environ["ANTHROPIC_ENVIRONMENT_ID"])
print(f"depth={stats.depth} workers_polling={stats.workers_polling}")
```

The same fields can drive alerts: `depth` for backlog and `workers_polling` for liveness.